Six pixels of corner rounding is a deliberate choice on pages generated by Anthropic's Small Business plugin: the style guide wants a slight radius and rejects putting `rounded-lg` on everything by default. That `border-radius: 6px` belongs to the `.panel` class, the bordered container that holds page content. Each panel has a `var(--paper-raised)` background, the card surface, placed over the `--paper` page color, outlined by `1px solid var(--line)` and padded by 1.5rem. The guide, `small-business/shared/artifact-style.md`, names this arrangement the ledger-card pattern.